`hook_no_verdict` tags a warning that arrived in version 0.3.325 of the Claude Agent SDK for TypeScript. It is delivered as a `system/informational` message and concerns `PreToolUse` hooks, which run ahead of a tool call. The SDK sends it when such a hook can't run, can't answer or times out, and has not refused its tool call.